**Analytics > Cowork**

Analytics > Cowork is the page of usage analytics for Claude Team and Enterprise plans that reports usage and activity metrics for Claude Cowork across the organization. It shows three things: Cowork sessions per day, the percentage of users with one or more Cowork sessions, and daily, weekly and monthly active Cowork users.